`phone:write:customized_number`, `phone:read:list_customized_number` and `phone:delete:customized_number` are the stems of the Zoom Phone OAuth scopes for an account's customized outbound caller ID numbers, according to the Zoom plugin's granular-scopes reference in Anthropic's knowledge-work-plugins repository. They cover adding, listing and deleting those phone numbers, respectively. Each stem is listed only with an `:admin` or `:master` suffix, as in `phone:write:customized_number:admin`.